**Claude plugins versus standalone skills and connectors**

A plugin installs and shares several Claude customizations as one unit. It isn't required for adding a single one: a skill (instructions for a task) or an MCP connector (access to a tool or data source) can be added to Claude on its own. Choose a plugin when you want a set in one install, such as everything for one tool or your team's standard setup.